**Q: Strange one. When Claude tries to reach my connector's MCP server, my infrastructure logs show `403 Forbidden`, but my app never returned those responses. What's sending them?**

The likely source is the CDN (content delivery network) or WAF (web application firewall) in front of your server. When infrastructure logs show `403 Forbidden` responses that your application didn't generate, that layer is likely blocking Anthropic's traffic. Claude reaches your MCP server from Anthropic's infrastructure, so a block there stops the connection.

The distinguishing clue is who produced the response. A `403` with `Invalid Host: <hostname>` is a different problem. It comes from the DNS rebinding protection in the TypeScript SDK's `createMcpExpressApp()` when you test through a tunnel, and you fix it by passing the tunnel's hostname in `allowedHosts`.